An IP dispute has flared up at a design company, and its counsel, Ingrid, needs to know what has been said, which agreements are affected and who is meeting when. `/brief incident [topic]`, from the `/brief` skill in the legal plugin of Anthropic's anthropics/knowledge-work-plugins repository, tells Claude to accept the incident topic or description, rapidly scan all connected sources, and compile an actionable incident brief.

Each source has a purpose. Email holds communications about the incident, and chat holds real-time discussions and escalations. Documents supply relevant policies, response plans and insurance coverage. The calendar shows scheduled response meetings. The CLM (contract lifecycle management system) yields affected contracts, indemnification provisions and insurance requirements. Only the sources Ingrid's team has connected are part of the scan.